Suppose a developer lines up the specification tables of two Claude models released under different names and finds no difference in limits or cost. With Claude Fable 5 and its verification-gated counterpart, that result is expected, because they are one model. The counterpart exists so that organizations that have passed one of Anthropic's verification programs can use it for defensive cybersecurity work, and it is called Claude Mythos 5.